**What to put in a custom tool `description`**

`description` matters more than anything else for the performance of a custom tool in Claude Managed Agents (beta), and it should be extremely detailed. Three to four sentences per tool is the target, with more for a complex tool. Cover four things:

- what the tool does
- when to use it, and when not to
- what each parameter means and how it affects the tool's behavior
- any important caveats or limitations